**Default Graph scopes of the local Microsoft 365 connector**

The local Microsoft 365 connector in Claude Desktop on 3P uses delegated Microsoft Graph permissions on its Entra app. Add them under **API permissions → Add a permission → Microsoft Graph → Delegated permissions**, then select **Grant admin consent for** the organization. The default scopes are `User.Read`, `Mail.Read`, `Mail.Read.Shared`, `Calendars.Read`, `Calendars.Read.Shared`, `Files.Read.All`, `Sites.Read.All`, `Chat.Read`, `OnlineMeetings.Read`, and `offline_access`. The app should hold whichever scopes the connector will request.